**Choosing limiter types for a Claude Opus 5.5 workspace cap**

A team wants to contain a staging workspace's use of Claude Opus 5.5. With the Rate Limits API on Claude Platform, the cap is an override on the model's `model_group`, which in this example also covers Claude Opus 5.6. The first decision is which limiter type, or measured quantity, to override.

- To restrict call volume, use `requests_per_minute`.
- For input, there are `input_tokens_per_minute` and `input_tokens_per_minute_cache_aware`.
- For generated text, use `output_tokens_per_minute`.
- `tokens_per_minute` and `tokens_per_day` are also settable.
- Fast mode has its own pair, `fast_itpmca` (input tokens per minute, cache-aware) and `fast_otpm` (output tokens per minute), usable where the list endpoints show them for the organization.

Several types can go in one request, shown here in Python:

```python
client = anthropic.Anthropic()

entry = client.organization.workspaces.rate_limits.update(
    "rlt_01NwFawrTvAijwqn8AjKVBPS",
    workspace_id="wrkspc_01JwQvzr7rXLA5AGx3HKfFUJ",
    limits=[
        {"type": "requests_per_minute", "value": 300},
        {"type": "output_tokens_per_minute", "value": 100000},
    ],
)
```

Pick numbers under the organization's, which the response reports as `org_limit`. A larger override is stored but the lower of the two values is enforced.

The second decision is how many types to name. Bundling doesn't make the change atomic: once the request validates, entries apply in turn, and a failure on the second leaves the first in place while returning an error. Repeating the request is safe because the values are absolute, though it overwrites edits that others made meanwhile to the named types. Types left unnamed keep their values, so naming only what the team owns limits the damage a retry can do.

The new cap takes effect within about an hour. This endpoint needs Admin API credentials and isn't available on Claude Platform on AWS.